Google Cloud's Agent Platform, formerly called Vertex AI, is a service that Google manages, and Claude Code can be configured to reach Claude models through it using a Google Cloud project. It is one of two offerings for using Claude through such a project. The second offering is Claude Models on Google Cloud (Anthropic managed). The two are set up differently in Claude Code, so the Agent Platform instructions should not be followed by someone whose project uses the Anthropic-managed offering, which has setup steps of its own.